The Zoom Meeting SDK React Native wrapper exposes six methods, as listed in the Wrapper API Reference of the partner-built Zoom plugin for Claude. Four of them take a `config` argument: `initSDK`, `joinMeeting`, `startMeeting` and `updateMeetingSetting`. The remaining two, `isInitialized` and `cleanup`, take no arguments. Their full signatures are:

```ts
initSDK(config): Promise<boolean>
isInitialized(): Promise<boolean>
joinMeeting(config): Promise<number>
startMeeting(config): Promise<number>
updateMeetingSetting(config): void
cleanup(): void
```